**Q: How do I pull usage and cost numbers programmatically? Does it matter whether we're on Claude Console or Claude Enterprise?**

Either kind of organization can get usage and cost reports through the Usage and Cost Analytics API. That route is open to Claude Console (Claude Platform) organizations and to Claude Enterprise (claude.ai) organizations.

The organization type matters in one respect: Claude Enterprise has a second route, the Claude Enterprise Analytics API, which also provides usage and cost reports. A Console organization therefore has one API for this job and an Enterprise organization has two. If you are building reporting that must serve both types, the Usage and Cost Analytics API is the one they have in common.